**Decision guide: allow or deny a paused tool call in Claude Managed Agents**

In Claude Managed Agents (beta, `managed-agents-2026-04-01`), a tool call can pause until the client approves or rejects it. These questions lead to the right reply.

**Is the call paused?** Three event types can represent a paused call: `agent.tool_use`, `agent.mcp_tool_use` and `agent.custom_tool_use`. The marker is the field `"evaluated_permission": "ask"`. An event with that value waits for the client's answer.

**Why did it pause?** A permission policy governs each call. The value `ask` appears under the `always_ask` policy, and it also appears under the `auto` policy whenever no determination was reached. A client whose agent uses either policy needs a way to answer.

**Who decides?**

| Situation | What to do |
|---|---|
| A person is available | Ask that person and send the answer |
| The application has its own rule | Apply the rule |
| The run is unattended | Send `deny` |

**How is the answer sent?** The reply is a `user.tool_confirmation` event, POSTed inside an `events` array. Its `tool_use_id` holds the `id` of the paused event, and `result` takes one of two values, `allow` or `deny`.

```bash
curl -X POST https://api.anthropic.com/v1/sessions/$SESSION_ID/events \
  -H "Content-Type: application/json" \
  -H "x-api-key: $ANTHROPIC_API_KEY" \
  -H "anthropic-version: 2026-10-21" \
  -H "anthropic-beta: managed-agents-2026-04-01" \
  -d '{
    "events": [
      {
        "type": "user.tool_confirmation",
        "tool_use_id": "sevt_abc123",
        "result": "deny"
      }
    ]
  }'
```

The example denies the call recorded as event `sevt_abc123`, which is the reply for a run with nobody watching.